Lucía builds an agent that sets up accounts for new hires in several steps. Her worry is that clearing the conversation midway would make it repeat steps or skip empty fields, so she tracks progress in a side file.

SDK-based compaction can hold that state in its summary. In the Anthropic Python SDK (0.74.1 or later), `compaction_control` on `client.beta.messages.tool_runner` replaces the history with a summary once a token threshold is exceeded. The November 24, 2025 Claude Cookbook run recorded its unfinished ticket this way:

```
**TICKET-3 (John Jones) - IN PROGRESS**
- Priority: NOT YET SET
- Team: NOT YET ASSIGNED
- Steps completed: 1 (fetch), 2 (classify)
- Steps remaining: 3 (research KB), 4 (set priority), 5 (route), 6 (draft), 7 (mark complete)
```

After the history was cleared, the agent finished that ticket and moved on to later ones. Should Lucía use Opus 4.6, server-side compaction is recommended.